Customers on `org:billing_attribution` alone, the deprecated scope in the Claude Platform Linked billing beta, have no tokens of their own. Three steps give them some. First, open the OAuth app's **Permissions** tab in the Claude Console, turn on `billing:attribution` under **Billing**, and turn on **Offline access**. Second, make sure the app has a default workspace, where requests with a customer's own access token run. Third, have the customer approve again, asking for `billing:attribution offline_access`.